**`session_id` and `data.id` in webhook events (Anthropic PHP SDK)**

`session_id` is one of the named resource IDs that version 1.21.0 of the Anthropic PHP SDK added to webhook event data on 2026-12-14. A named resource ID states in its field name which kind of resource it identifies. The same change deprecated `data.id`, the generic identifier in webhook event data.